Tomás thinks he knows why the greeting-card verse generator was slow yesterday: his own function that looks up card designs. Since the fix sits in his application and leaves the agent untouched, he sees no reason to look at how the agent organized the job.

The job was a dynamic workflow run on Claude Managed Agents (beta), steered by a workflow that the agent wrote. Before editing anything to improve a past run's quality, cost or speed, that workflow should be read, and this holds for changes in client code as much as for changes to the agent. Event timings show when phases and threads ran, not what the workflow made them wait for.

Tomás starts with the free material, `workflow_run.created` and each thread's first input, then spends one paid turn asking the agent to print the workflow. If it can't be obtained, his change is an inference from events and threads.